**"Google (gcp) credentials aren't enabled for this organization" (Claude Tag)**

In Claude Tag, the HTTP 403 reason "request blocked: Google (gcp) credentials aren't enabled for this organization" means that a Google Cloud identity is connected in a bundle, but Google Cloud federation is off for the organization. The request was refused on purpose, so retrying won't help. To resolve it, contact the organization's Anthropic account team.